An appliance retailer's support developer worries about customers who leave out details. Someone types "When does my 90-day warranty expire?" without saying when they bought anything, and her current fix is a mandatory form that shoppers find tedious.

An agent built with Claude, meaning Claude given a goal and tools that it combines itself, can recognize when it needs additional information. Claude Academy's course on Claude with Google Cloud's Vertex AI walks through this very question using a datetime tool set. In that example Claude first asks the user when they obtained the warranty. Once it has the answer, it passes that date to `add_duration_to_datetime`, a tool that adds time to a given date, and calculates the expiration date. The developer can give her agent such a date-addition tool, so that the missing start date is collected in conversation rather than in a form.